An amateur astronomy club's observing planner has a long style guide, a short blurb for organizers and twenty little labels. The volunteer developer wants to know what fits where before writing any validation.

CreateAgent in Claude Managed Agents (beta, header `anthropic-beta: managed-agents-2026-04-01`) has a separate top-level field for each. The style guide goes in `system`, the optional system prompt string, which holds up to 100,000 characters. The blurb goes in `description`, also an optional string, capped at 2048 characters. Labels go in `metadata`:

```json
{
  "name": "Observing planner",
  "model": "claude-opus-5-6",
  "description": "Plans club observing nights.",
  "system": "You plan telescope sessions for club members.",
  "metadata": { "club": "north-valley" }
}
```

The twenty labels are the problem, because an agent's `metadata` allows at most 16 pairs. Keys must be 64 characters or fewer and values 512 characters or fewer, so four labels have to be merged or dropped.